Charts, dashboards, and cohorts in Amplitude can be created and edited, not only read, when Claude Tag reaches Amplitude through Amplitude's MCP tools on the sign-in route. An admin keeps that ability in check through the role assigned in Amplitude. Project by project, pick the narrowest role that still lets the channels do their work; Viewer is one example. The role goes on the dedicated Amplitude user, the account made for the connector and used with **Sign in to Amplitude as Claude**.